**Calling a backend API from Python MCP tools**

Tools on an MCP server that wraps a company API need a connection to that API. One approach is a single shared client, defined once in `server.py` with the API's base URL and used by each tool. A made-up room booking server does it this way:

```python
import httpx2

# your tools use this connection to call the booking API
api = httpx2.AsyncClient(base_url="https://booking.example.com")
```

The library behind this client arrives together with the MCP Python SDK and is named `httpx2`.